**How do I see which model Claude Code is using right now?**

*New here. I'm in the middle of a session and have no idea what model I'm talking to, or how to swap it.*

Two slash commands handle this from inside the Claude Code session. Type `/status` to see the model the session is currently running on. Type `/model` to change it.

```text
/status
/model
```

Checking with `/status` is useful even when you remember what you saved, because a session can land on a different model. That happens, for example, when an organization admin has set a default that overrides your saved choice, or when Claude Code has switched to a fallback model.